`stored_at` is the name that Anthropic's sample Security posture detection rules use for the time at which you stored an activity in your SIEM (security information and event management) system. It is your own field; the Compliance API Activity Feed does not supply it. Unless a rule says otherwise, run it over the time since its last completed run, measured by `stored_at` and not by `created_at`, because an activity can arrive late. The sample queries leave this time range out.